**Why unchanged instructions miss the cache in a one-string prompt**

Consider a support agent built with the TypeScript Claude Agent SDK whose custom system prompt holds fixed triage instructions plus details of the current ticket. When the two are concatenated into a single string, each new ticket produces a different system prompt, so even the unchanged instructions miss the prompt cache. The fix is to pass `systemPrompt` as an array and put the `SYSTEM_PROMPT_DYNAMIC_BOUNDARY` marker between the instructions and the ticket details. This array form exists in TypeScript only and is intended for exactly this mix of constant instructions and per-request context.